**When I replay earlier turns to Claude over the Anthropic API, how do I mark who said what? Do I label Claude's old replies as "bot" or "claude"?**

Use neither of those labels. Messages in a conversation history are formatted with the roles "user" and "assistant". Each message has a `role` that identifies the speaker and a `content` that holds the text. In Python, with `text` as the message text, the two shapes are:

```python
user_message = {"role": "user", "content": text}
assistant_message = {"role": "assistant", "content": text}
```

Your questions and follow-ups take the "user" role, and Claude's earlier replies take the "assistant" role. Since the Anthropic API stores no messages, you keep these in a list in your application and send the complete list with each request.